Priya builds a recipe app in TypeScript and has a function that converts measurements. She has been pasting conversion tables into the prompt, and she would rather have Claude run her function.

A custom tool in the TypeScript Claude Agent SDK fits: it is a function you define that Claude can call during a conversation. Import `tool` and `createSdkMcpServer` from `@anthropic-ai/claude-agent-sdk`, and `z` from `zod`. The `tool()` helper takes four arguments in order: the name Claude uses to call it, a description Claude reads to decide when to call it, a Zod input schema, and an async handler.

```typescript
import { tool, createSdkMcpServer } from "@anthropic-ai/claude-agent-sdk";
import { z } from "zod";

const convert = tool(
  "convert_units",
  "Convert a value from one unit to another",
  { value: z.number().describe("Value in grams") },
  async (args) => ({
    content: [{ type: "text", text: `${args.value * 0.035274} ounces` }]
  })
);
```

The handler's `args` take their types from the schema.